**Claude API telemetry destinations: which call shows a destination's workspace list, and in what order?**

Use the beta endpoint List Telemetry Destination Workspaces:

```
GET /v1/organizations/telemetry_destinations/{destination_id}/workspaces
```

It returns the workspaces on that destination's workspace list, ordered with the newest entry first. A telemetry destination is an OpenTelemetry destination registered for the organization, and `destination_id` in the path picks which one. The call matters because the workspace list of an `include` or `exclude` destination isn't part of the destination object, so listing the workspaces is how a caller reads it. Such a list holds at most 1,000 workspaces.